**Q: I'm a bit nervous about letting Claude run commands on employee laptops. If we use our own provider for Claude Desktop, does the sandbox get weaker or move to the cloud?**

Neither. Claude Desktop on third-party (3P), which routes model inference through a provider you configure, uses a local VM as its code execution sandbox, identical to the one in standard Claude Desktop.

In tasks, three limits apply:

- Shell commands run in a hardened VM.
- File access is scoped to the folders you allow.
- Web fetches are scoped to your egress allowlist.

Those three points describe tasks. Sandboxing and file access for Code sessions are covered separately, so check them independently if your users work in the Code tab.